**Q: I mostly write JavaScript. Is the `pattern` line in a hookify rule a JS regex? And what text does it get tested against?**

The syntax is Python regex, not JavaScript. In the hookify plugin, `pattern` is the simple format, used for rules that have a single condition. The text it is matched against depends on the rule's event. For `bash` events, which cover Bash tool commands, it is the command. For `file` events, which cover the Edit, Write and MultiEdit tools, it is `new_text`.

The writing-hookify-rules skill gives this example:

```yaml
event: bash
pattern: rm\s+-rf
```

Here `\s+` stands for one or more whitespace characters, so the rule matches `rm -rf` with one space or several.